**Q: I'm new to legal operations and have been asked to look over Claude plugins for our group. Who is the Bloomberg Law one meant for?**

According to its listing in the Claude marketplace, the Bloomberg Law plugin is built for legal teams. The listing's wording is: "Built for legal teams that need reliable docket research, case monitoring, and workflow integration powered by Bloomberg Law." That names three needs: researching dockets (courts' records of cases), monitoring cases, and integrating with a team's workflow. The plugin connects Claude to Bloomberg Law MCP, where users can search federal and state court dockets and follow matters with alerts and tracks.